Five tools come with the Claude Desktop extension for document processing with Nutrient. Two of the names begin with `document_`, namely `document_processor` and `document_signer`. The remaining three are `ai_redactor`, `check_credits` and `sandbox_file_tree`. A user who sees this set of five tool names is looking at Nutrient DWS, the plugin on the Claude marketplace whose page lists them under the heading "Tools."